# Troubleshooting `tool_reference` results in the Claude Messages API

**Applies to:** Messages API requests, including those that use async tools. A request uses async tools if it has the wait tool, a running result (a `tool_result` with `status: "running"`), or a late result (one that follows an earlier result of the same call).

**Symptom.** The API returns a 400 `invalid_request_error` before calling Claude, and the message contains `cannot be mixed with other content`.

**Cause.** A tool result carries `tool_reference` blocks and also has text, an image, or a document in its `content`. These blocks can't share a result with such content.

**Fix.** Strip the other blocks out until `content` holds the `tool_reference` blocks and nothing else.

**A similar error.** If the result in question is a running result or a late result, the message is different: ``a `tool_result` that holds a `tool_reference` block``. That error appears even when the `tool_reference` block is alone in `content`, because a call that returns such blocks accepts one result only.

**What happens to the removed content.** Claude never receives the text or image that you took out. If Claude still needs it, return it from a later tool call. A tool that reports the status of the work is one suitable carrier.

**Prevention.** Identify each tool that can return `tool_reference` blocks. Let such a tool finish, then answer its call with a single final result, and keep every other kind of block out of that result.